Leads of the MCP Apps Working Group (WG), the Model Context Protocol (MCP) group for interactive user interfaces, make three kinds of decisions autonomously: meeting logistics and scheduling, proposal prioritization within the WG, and triage and closure of in-scope SEPs (MCP proposals). SEP triage and closure come with a condition, which is a documented rationale. Approval of WG Members works differently and rests with WG Member sponsors.